**Archiving a Managed Agents session thread at api.anthropic.com: where does my API key go?**

In the `Authorization` header, as a bearer token. The Claude API example for the Archive Session Thread endpoint, which belongs to the Managed Agents beta, authenticates with this line:

```bash
-H "Authorization: Bearer $ANTHROPIC_API_KEY"
```

The shell variable `ANTHROPIC_API_KEY` holds your key, and the double quotes let the shell expand it. This form applies to requests sent to `api.anthropic.com`. The Claude Platform on AWS example uses AWS SigV4 signing instead, and the Google Cloud (Anthropic managed) example sends a bearer token that comes from `gcloud` rather than an API key.